**I clicked Publish app for our Linked billing app, and a dialog box opened with another button that also says Publish app. Is the second one the real thing, or does it just submit us for review?**

For an organization with invoiced billing, the second click publishes the app. The Claude Console flow is **Publish app**, then **Publish app** again in the dialog box. Anthropic doesn't review apps from these organizations, so yours is live right away and any eligible customer can link to it.

Invoiced billing means that Anthropic invoices your organization for API usage and you don't buy prepaid credits. You need the Admin role, and client authentication must already be set up. Linked billing is part of Claude Platform OAuth, a Beta Service.